During a pilot rollout, an endpoint engineer collects error reports from newly set-up machines. The wording differs from ticket to ticket, and she wonders whether she is facing several separate problems.

In Claude Desktop connected to Claude for Government, these messages share one cause:

- **Couldn't download Claude's workspace**
- **Failed to start Claude's workspace**, with a download error under it
- A session that fails to start with **Couldn't download Claude Code** or **Couldn't install Claude Code** (shown as "Host Claude Code binary not available" in Chat and Cowork before Claude Desktop 6.6395.0)

Each means that the app could not download a complete, verified copy of the Cowork workspace or of the agent helper, the component containing Claude Code, from `downloads.claude.ai`. The engineer treats the tickets as a download problem involving that host and follows the Claude Desktop troubleshooting guidance titled "Cowork workspace or Claude CLI fails to download".